Listing every possible speed-up serves a Claude API project poorly, since most options do little for a particular workload. A long prompt read again on every call points toward prompt caching, while slow tools between model calls point toward running independent read-only calls concurrently. Matching the location of the wait to a few options, each with its reason, produces the preferred result: a short list of latency levers chosen for the workload's shape.